**Q: I like to know what a script does before I run it. What happens when I launch `start.sh` in the Sentry triage quickstart?**

The guided setup of the Sentry triage quickstart for Claude Managed Agents (in anthropics/claude-quickstarts) begins with two commands:

```bash
cd managed-agents/sentry
./start.sh
```

First, the script installs or updates Sentry's Agent Plugin for Claude Code at project scope, and `.claude/settings.json` records it. Then it starts Claude with the repository's walkthrough. From there the guide provisions the resources, creates the schedule, runs the agent once, and downloads the resulting report. It finishes by asking whether you want to leave the schedule active.